**An allowlist entry that has no effect**

If a directory connector lists `example.com` with no scheme, an `http://` origin, or a malformed value as a trusted link destination, the entry is ignored, and it won't remove Claude's **Open external link** modal for the MCP App's `ui/open-link` requests. An entry counts only as an HTTPS origin (`https://example.com`) or a custom URI scheme (`example-app:`), the two forms permitted in the **Allowed link URIs** field of a Connectors Directory listing.